**Showing text live and still getting a parsed object in Ruby**

An application can print Claude's raw text while it is being generated and obtain a parsed model instance once generation ends. With the Anthropic Ruby SDK, the live part comes from iterating over `stream.text`. The parsed result has to wait for the stream to complete, after which it sits on the accumulated message as `parsed_output`. To set this up, pass the structured outputs parameter `output_config` to `messages.stream`.

```ruby
class Output < Anthropic::BaseModel
  required :value, Float
end

stream = anthropic.messages.stream( # anthropic is an Anthropic::Client
  model: "claude-sonnet-5-6",
  max_tokens: 1024,
  messages: [{role: "user", content: "give me a famous number"}],
  output_config: {format: Output}
)

stream.text.each { |text| print(text) }    # raw text as it arrives
stream.accumulated_message.parsed_output   # after completion
```